**The code exchange after an approval with different scopes (Linked billing beta)**

The code exchange in Claude Platform's Linked billing beta replaces a connection when a linked customer approves scopes that don't match the ones it holds. Take a customer linked with `billing:attribution` who now approves that scope plus `offline_access`. The exchange ends the earlier connection, ends its OAuth tokens with it, and creates a connection that has a new ID. Save both the new connection ID and the new OAuth tokens, since the values you stored before belong to a connection that has ended.